The founder of a two-person catering business wants to see whether a prospecting tool has any office managers worth contacting before he spends money on it. His question is which steps are free and which will draw down his balance.

For the FullEnrich plugin in the Claude marketplace, the first requirement is a FullEnrich account; the plugin cannot be used without one. Search previews are free, so he can look at what a search turns up at no credit cost.

Three kinds of action consume credits: enrichment, which adds work emails and phone numbers to selected contacts; reverse email lookup; and search exports. He can preview searches until he has a group worth pursuing, knowing that credits are used once he enriches those contacts or exports the search.